A developer of a dependency-update bot wants a backup of the folder that the bot worked in before it began deleting files. The bot is an agent on a self-hosted Claude Managed Agents server, and his usual backup script follows every symbolic link that it meets.

That script is the wrong choice for this job. Copying files out of a session's `/workspace` calls for a tool that doesn't follow symbolic links, and `tar` is one such tool. A symbolic link is a file system entry that points to another path, so a tool that follows links reads whatever sits at the target.

He can take the copy with `tar` from the session's running container or pod, or from the `/workspace` volume mounted read-only. Afterward, he confirms that no error was printed and that `tar -tf` lists the files that he expects.